**Setting up a Claude Tag on-call agent**

A Claude Tag on-call agent like the one Anthropic's CI team runs requires a Claude Team or Claude Enterprise plan. Sachin Malhotra's August 18, 2026 article summarizes the remaining steps:

- The organization owner adds Claude to the on-call Slack channel via Claude Tag.
- The owner also helps connect Claude in that channel to the appropriate connectors and GitHub repo, and sets up Claude Code Remote.
- Claude is added to the incident channel and instructed to monitor for incidents and immediately triage.